**Our developers run Claude Desktop on Windows laptops and want Claude to work on a remote Linux box. What does the laptop use to make the connection?**

In an SSH remote session, Claude Desktop on a Windows device reaches the host in one of two ways: through an OpenSSH client on the device, or through the SSH client that is built into Claude Desktop. The settings that govern the SSH client apply to Windows devices too. Two of those keys matter most when you prepare a Windows fleet. `sshTransport` selects between OpenSSH and the built-in client, and `sshClientPath` points Claude Desktop at a specific client program.